**Chat and Cowork unified** affects how Team and Enterprise members carry over and share work in Claude Science (beta). With it on, they pick up work from the standalone Claude Science desktop app, which has closed, where they left off, and they share an analysis with teammates through a link. When Claude Science is used in Cowork only, they download their files from the standalone app's work and start a new task. Sharing in that setup means sending teammates the files.